**Is `phone:master` in Zoom's classic OAuth scopes more than read-only? I believe it allows changes too.**

You're right. The Zoom plugin for Claude (in anthropics/knowledge-work-plugins) gives this description for `phone:master` in its classic scopes reference: "View and manage all sub accounts' Zoom Phone information". An app holding that scope can both view and manage Zoom Phone data across sub accounts, and the long list of Zoom Phone APIs attached to it mixes the two kinds of operation. Read calls include "List phone users", "Get device details" and "Get phone account settings". Write calls include "Update a user's profile", "Create a call queue" and "Delete a device".